Tracing a transaction from start to finish through a process, known as a walkthrough, shows whether a control sits at the right point and whether it addresses the risk identified. This work is done at least once a year, or when processes change. The underlying question is whether the control is properly built to prevent or detect a material misstatement in the relevant assertion. The `audit-support` skill in Anthropic's finance plugin, which covers SOX 404 control testing, calls this design effectiveness.